Claude Desktop looks for changes from Claude for Government at launch and continues checking while it is running. Because of this, an administrator who enables data moves for members does not have to push anything to devices afterward. Turning on the switch and selecting **Save changes** in the browser-based admin portal is the administrator's part in enabling **Export and import between computers**.